Keiko's warehouse team in California wants the order report generated at nine each weekday morning, local time. The agent is already set up as a deployment, a configured agent instance, in Claude Managed Agents, so only the timing has to change.

She calls the beta Update Deployment endpoint with a cron schedule:

```bash
curl https://api.anthropic.com/v1/deployments/$DEPLOYMENT_ID \
    -H 'Content-Type: application/json' \
    -H 'anthropic-version: 2026-10-21' \
    -H 'anthropic-beta: managed-agents-2026-04-01' \
    -H "Authorization: Bearer $ANTHROPIC_API_KEY" \
    -d '{"schedule": {"expression": "0 9 * * 1-5", "timezone": "America/Los_Angeles", "type": "cron"}}'
```

The schedule object has three parts here: `expression`, `timezone` and `type`, and it fully replaces any earlier schedule. In Anthropic's example response, the returned schedule carries two more fields, `last_run_at` and `upcoming_runs_at`. The upcoming entries there read `2026-03-17T16:00:00Z` and `2026-03-18T16:00:00Z`, which gives Keiko a way to confirm the timing.